**Infrastructure planning: what do we need to provision for Claude's bash and text editor tools?**

*We're estimating hosting for an agent on the Claude API. Can we skip the container line item, since these tools come from Anthropic?*

Keep the line item. Anthropic defines the bash and text editor tools, but they are client-side tools, and Anthropic hosts no sandbox for client-side tools. Claude only returns a `tool_use` block; the command or file operation runs in your code, wherever you choose to run it. Any sandbox is yours to host, for example a container or a virtual machine for the bash tool. Isolation matters here because the commands Claude produces are untrusted model output. Security guidance for the bash tool is at `https://platform.claude.com/docs/en/agents-and-tools/tool-use/bash-tool#security`.